Every time a hotel chain opens a property, someone clicks through claude.ai to set Claude up in the new staff Slack channel. A platform engineer wants to replace those clicks with code in the chain's onboarding service.

The Claude Tag API makes changes to Claude Tag programmatically, such as setting up a channel or attaching a Bundle. Two conditions decide whether the engineer can use it. The API is available to Claude Enterprise organizations only, so the chain's plan has to be Enterprise. It is also in beta, and its beta header value is:

```
experimental-claude-tag-2026-10-21
```

The onboarding service sends that beta header with its Claude Tag API requests. If the hotel chain is not a Claude Enterprise organization, the API is unavailable to it, whatever header the service sends.